Priya, a platform engineer, has watched her team's Claude Code plugin grow from a handful of files into a tangle of slash commands, helper agents and event scripts. She wants Anthropic's own written guidance on how to arrange them before she starts moving anything.

That guidance is in `component-patterns.md`, a reference file in the plugin-structure skill of the plugin-dev plugin. It lives in Anthropic's claude-plugins-official GitHub repository at this path:

```
plugins/plugin-dev/skills/plugin-structure/references/component-patterns.md
```

The file describes advanced patterns for organizing the components of a Claude Code plugin, such as commands, agents, skills and hooks. It opens with the component lifecycle, covering discovery and activation, and then shows directory layouts with notes on when to use each. Priya can compare her plugin against those layouts and choose one for each component type.